**When Claude's flowchart shows up as code in VS Code**

A flowchart that appears as a block of text in the chat panel, not as a picture, points to one of two unmet conditions in the Claude Code VS Code extension. Either the extension is older than version 2.1.334, or the **New Look** setting is off. With both in place, diagrams in responses are drawn. The text behind them is Mermaid, a format for describing diagrams that Claude can write.